**Q: I'm new to this and a bit worried. What if people open Claude Cowork once, have no idea what to ask it, and never come back?**

Anthropic's guide "Deploying Claude across your organization" calls this the cold-start problem and says it is real: someone who opens Claude Cowork and doesn't know what to do closes it. The recommended fix is to have champions, the early adopters leading your rollout, use pre-configured plugins so they get value in the first session. In the guide's example, a person who opens Claude Cowork, types `/morning-briefing` and gets something useful in ninety seconds comes back the next day. Anthropic's open-source plugin library covers sales, legal, finance, marketing, product, HR and more.